**MCP icon metadata is untrusted input**

Icon metadata in the Model Context Protocol (MCP), the data that servers expose through the `icons` property, comes with a security obligation in revision 2026-07-28. Consumers MUST take appropriate precautions when handling icons to prevent compromise. Both the metadata and the icon bytes themselves are to be treated as untrusted inputs, with defenses against network, privacy and parsing risks.